Can a company's own software use the models behind claude.ai and Claude Code? It can, because those very models are available through code. A team writing a support chatbot over its help-center articles, for example, has two routes to them: sending requests through the Messages API, or handing the agent loop to Claude Managed Agents. Both routes belong to Claude Platform, which is the name for this programmatic access to Claude models.